**Briefing: reported results from Triple Whale's Claude-powered agents**

*Who.* Triple Whale is the subject of an Anthropic Claude Platform case study, which files it under ecommerce, small company size and North America. It uses Claude to run AI agents that automate complex analysis for brands of all sizes, covering how they acquire, retain and convert customers and how they run operations. Its default agent model, chosen after testing, was Claude 3.7 Sonnet.

*Aggregate figures.* Anthropic's case study reports that the agents helped early customers raise their north star KPIs (key performance indicators) by upwards of 50%. Those customers also saw reporting time fall by more than 70%. The figures apply to early customers.

*Creative review.* One customer gave the Creative Analysis agent 600 marketing assets to review. Work that had taken five hours was finished in 10 minutes, which left the team free to focus on strategy instead of manual review.

*Record revenue.* A different customer followed an agent's exact recommendation to scale specific areas of marketing spend. The result was the customer's highest revenue day ever, $200,000 above its earlier record.

*Company view.* Anthony DelPizzo, Triple Whale's Director of Product Marketing, said of the agents: "Our AI agents automatically identify trends and opportunities in the data that brands couldn't find manually. This gives even small teams with limited resources the ability to make data-backed decisions that previously required teams of dedicated analytics specialists."

*Scope.* The creative review and the revenue record each describe a single unnamed customer, as reported in the case study.